**Q: MCP task IDs: can I just use an incrementing integer?**

Not as a JSON number. Model Context Protocol proposal SEP-1686 (Tasks, created 2025-10-20) says task IDs MUST be string values, such as `"786512e2-9e0d-44bd-8f29-789f320fe840"`. In that design the requestor, meaning the party sending the request, generates the ID, and it SHOULD be unique across all tasks controlled by the receiver that handles the request. A receiver that gets a request with a task ID in `_meta` MAY validate that the ID is not already associated with one of its tasks. That check is optional, so a requestor should not rely on it to catch duplicates. SEP-1686 is a historical record of the experimental tasks feature in the `2025-11-25` specification; consult the current specification for authoritative rules.